Beta is the release stage that a team should record when it lists the Claude features it uses on Amazon Bedrock and comes to Enterprise Frontier Safeguards (EFS). For example, an engineer asked whether EFS on Bedrock is still in beta should answer yes. Questions about how Bedrock's controls or retention behave during this stage go to AWS.